**`/logout` with a Claude apps gateway**

```
/logout
```

In Claude Code, this command deletes the gateway credential from the developer's machine. The gateway server included in the `claude` binary advertises no `revocation_endpoint` (an endpoint that receives stored tokens so a gateway can end a session on its side), so signing out from that server ends the session on the developer's machine only. Forcing sessions out server-side is done with JWT secret rotation.